The ai-governance-legal cold-start-interview skill states that EU AI Act roles attach to systems, not to companies. For a user whose jurisdiction footprint includes the EU, the role (provider, deployer, importer, distributor, authorized representative or product manufacturer) and the risk tier are assessed separately for each AI system. One company may therefore be the deployer of one system and the provider of another. The skill responds by setting up a system inventory in place of a single company-level role.